# Which migration path leads to the Claude Agent SDK?

The route depends on what your code uses today. The Claude Code SDK mentioned below is the earlier name of the Claude Agent SDK.

**Your project uses the Claude Code SDK in TypeScript or JavaScript.** Swap the npm packages, removing the old one first:

```bash
npm uninstall @anthropic-ai/claude-code
npm install @anthropic-ai/claude-agent-sdk
```

After that, update the imports, correct `package.json` if it still names the old package, and review the breaking changes for code edits.

**Your project uses the Claude Code SDK in Python.** Swap the pip packages in the same order:

```bash
pip uninstall -y claude-code-sdk
pip install claude-agent-sdk
```

If `requirements.txt` or `pyproject.toml` lists `claude-code-sdk`, put `claude-agent-sdk` in its place. Then update the imports and review the breaking changes.

**Your project uses the OpenAI Agents SDK.** The rename steps above address Claude Code SDK projects, so turn to the OpenAI Agents SDK migration recipe instead. It follows one worked example and shows, for each primitive (each basic building block) of the OpenAI Agents SDK, how it maps onto the Claude Agent SDK.

**You need documentation along the way.** Look in the Claude Code docs. The SDK's material was reorganized there and is now collected in a dedicated Agent SDK section.